**We generate book-length manuals and stitch several Claude responses together. Was there ever a way to get far more text in one turn?**

The Message Batches API added one on March 30, 2026, when its `max_tokens` cap was raised to 300k. The purpose was longer single-turn outputs, and long-form content was a named use alongside structured data and large code generation tasks.

Three conditions applied. The raise was for the Message Batches API, it covered Claude Opus 4.6 and Claude Sonnet 4.6, and requests had to include this beta header:

```
output-300k-2026-03-24
```

For manuals, that meant submitting the job as a batch on one of those two models with the header included.